**Q: Am I correct that the corporate-legal `/tabular-review` skill will flag something odd like a 99-year term rather than just reporting it?**

Yes. During its normalization pass, which runs after every document has been processed, the `/tabular-review` skill in the anthropics/claude-for-legal repository has Claude do two things with `date`, `duration` and `currency` columns. It checks that the values in each column share a consistent format and normalizes them. It also marks implausible values as `needs_review`, the state used when something was found but a human has to make the call. The skill's own examples of implausible values are a 99-year term and a $1 cap.